After an acquisition, Ruth onboards twenty engineers whose accounts were imported into the company directory. Several of them finish the login form for Claude Code and then land on "Sign-in could not be completed".

Claude apps gateway shows that text at `/oauth/callback` when the email domain is rejected, when validation of the id_token (the identity token issued by the identity provider, or IdP) fails, or when `email_verified` is explicitly `false`.

Ruth checks that `allowed_email_domains` covers the newcomers' domain and that the IdP returns a verified `email` claim. If the IdP emits email under another claim name, she sets `oidc.email_claim` to that name. An `email_verified: false` value can't be worked around in the gateway, which always rejects it and offers no override. She has to fix the verification on the IdP side.